Claude for iOS and Claude for Android are both accepted purchase channels for the Claude API credits included with Max, Ultra, and Team plans. An eligible plan bought through either mobile app qualifies for the monthly credits. The claim itself is made on claude.ai in a web browser, where the subscriber links a Claude Console organization to the plan.